`oss-review`, a skill in Anthropic's ip-legal plugin from the claude-for-legal repository, puts SSPL, BUSL, Commons Clause, Elastic License, Confluent Community and the fair-source family in a "non-OSI source-available" bucket. It states that these are not open source: they restrict commercial use, competing-service use or both, so the specific license has to be read. Its "other / custom / unknown" bucket takes vendor-specific and proprietary licenses, missing license files, and conflicts between the license file and the headers. There the instruction is to stop and not treat the package as permissive by default.